**Q: I run a small agency with several clients. I believe Claude can move between client workspaces with the Orshot connector. True? What else helps with organization?**

That's true. Switching between client workspaces is one of the things Claude can do with the Orshot connector, which links Claude to Orshot, an API that renders images, PDFs and videos from templates. For organization, Claude can also sort templates into folders and share them with your team. A further capability concerns delivery: Claude can mint signed dynamic URLs, which Orshot's listing says are for OG images (the preview images for shared links) and for embeds. The related tools include `orshot_create_template_folder` and `orshot_create_dynamic_url`.